**I copied a Linked billing sample and it has a client ID and a redirect URI filled in. Does my identity provider give me the real ones?**

No, both come from the Claude Console. Open your OAuth app's page there and take the client ID and the redirect URI from it, then substitute them for the sample's values. All of the Linked billing samples need that replacement: SDK, CLI, cURL, and requests to `auth.claude.com`.

What your identity provider does supply for Linked billing is the client assertion, a JWT for the app's **Expected audience** that authenticates requests to `auth.claude.com`. Linked billing, which bills Claude API requests to a customer's Claude organization, is in beta on the Claude API.